Every September, an IT administrator named Ingrid sets up video accounts for dozens of new teachers in a school district. Afterwards she loses track of which accounts were changed, switched off or removed, and she wants her staff directory to follow those changes.

For this, the webhooks subscriptions reference of the Zoom plugin (partner-built/zoom-plugin in Anthropic's knowledge-work-plugins repository) lists the Users API → Webhooks skill chain. A skill chain joins API calls with webhooks, the real-time notifications that Zoom sends to an endpoint. This one means creating a user and subscribing to user events, and its use case is user lifecycle tracking. The user events available are `user.created` (new user added), `user.updated` (user details changed), `user.deleted` (user removed), `user.deactivated` and `user.activated`. Ingrid creates each teacher through the Users API, subscribes to these events, and updates her directory as they come in.